**Alert when an approval is left waiting**

*In my Claude Agent SDK app, approvals go through a `canUseTool` callback. I expected my `Notification` hook to fire the instant a permission request came in, but it doesn't. Why?*

It isn't meant to be instant. In SDK sessions, Claude Code runs the `Notification` hook for the `permission_prompt` notification type once a permission request has waited about six seconds on your `canUseTool` callback. The trigger is that wait, and not the arrival of the request.

Check your version too. The `permission_prompt` notification requires TypeScript Agent SDK v0.3.233 or later, or Python Agent SDK v0.2.139 or later. If you're on an earlier release, upgrade, then test by leaving a permission request pending for more than about six seconds.